**Code review flagged my queue worker because every job it picks up creates a fresh Claude Managed Agents agent before starting a session. It runs fine, so what's the objection?**

The reviewer is right. An agent in Claude Managed Agents is a persistent object, so it is created once and then referenced by ID. Calling `client.beta.agents.create` in the request path, here once per job, is the pattern to avoid. Move that call into setup, save the ID that it returns, and have the TypeScript worker pass the saved ID to every later `sessions.create`:

```typescript
// per job: agentId and environmentId were stored during setup
const session = await client.beta.sessions.create({
  agent: agentId,
  environment_id: environmentId,
  async_tools: { type: "enabled" },
});
```

For the setup step itself, the recommended route is to define the agent as a version-controlled file and sync it with the `ant` CLI's `ant apply` command.